**The `tree/<branch>/<dir>` URL form for skills**

`https://github.com/<owner>/<repo>/tree/<branch>/<dir>` is the URL form that `ant apply` (`ant` CLI 1.30.0 or later) accepts as a skill reference for a Claude API agent:

```yaml
skills:
  - https://github.com/<owner>/<repo>/tree/<branch>/<dir>
```

The command downloads that directory and uploads it as the skill. A directory of Anthropic's open-source `anthropics/skills` repository is one possible target. The skill is pinned to the resolved commit until a run with `--upgrade`. Private repositories need `GITHUB_TOKEN` set.